An operations lead asks Claude Duet to pull figures from a spreadsheet on her laptop, tidy up a document she made in Claude, and work through her team's Slack. The results fall short, and she suspects a broken setup. These are limits of the research preview. Claude Duet works on its own computer in the cloud and can't see the files on hers, nor can it see all of her projects. It can read her work in Claude but can't change it, so the edit to that document is hers to make.

Some connectors, Slack among them, work with limits in Claude Duet. Personal Finance isn't available in Claude Duet at all. For files, a connector such as Google Drive is among the apps Claude Duet works with.